A `user.message` event should come from your own application in a Claude Managed Agents session with async tools (beta, header `managed-agents-2026-04-01`). The API rejects it when the request carries either of two kinds of credential: one that Anthropic issued to the agent's environment, or one that Anthropic limited to a single session. The status can be 403 or 400, so error handling should expect both.